**I think I dropped a key from `config/mcp-proxy.yaml`. I have three at the top level. How many should there be?**

Four: `listen_addr`, `tunnel_domain`, `tls` and `routes`. This file configures the proxy, one of the two tunnel containers in the MCP tunnels quickstart for Claude Platform (research preview). On macOS or Linux it is generated like this:

```bash
cat > config/mcp-proxy.yaml <<EOF
listen_addr: ":8080"
tunnel_domain: ${TUNNEL_DOMAIN}
tls:
  cert_file: /data/tls.crt
  key_file: /data/tls.key
routes:
  echo: http://hello-mcp:9000
EOF
```

Compare your copy line by line. The `tunnel_domain` value is filled from the `TUNNEL_DOMAIN` variable, which holds the **Domain** you copied from the tunnel's **Connection** section in the Claude Console. `tls` has two children, and `routes` has the single `echo` entry.